**I thought Claude Desktop always retries without the review when our gateway throws an error. Why does every Auto mode turn just die?**

The retry covers only certain errors. On an LLM gateway, a session resends the request without asking for the provider's review after `400`, `403`, `422`, or a `500` or `502` with no `request-id` header, which lets Claude Code's built-in safety check take over while that check lasts.

Other errors, such as `401`, `404`, or `413`, get no such resend. If each request that asks for the review receives one, every Auto mode turn fails. A `500` or `502` whose response does include a `request-id` header has the same result, because the session regards it as the provider's own error.